# Design Note: The Shape of SEP-973's Metadata Extension

**Context.** SEP-973 (created 2025-07-15, Final) extended the Model Context Protocol (MCP) with display metadata. This note describes the accepted design. Later revisions are tracked in the current MCP specification and its changelog.

**Origins.** Prior work in web manifests served as the foundation. The proposal also consolidated community feedback by merging PR #417 and PR #862 into a single enhancement.

**Decision 1: extend the object that describes an implementation.** In TypeScript, the result is:

```typescript
export interface Implementation extends BaseMetadata {
  version: string;
  icons?: Icon[];
  websiteUrl?: string;
}
```

Here `Icon` is the type for one icon, with a required `src` URI and optional `mimeType` and `sizes` strings. The `icons` list gives clients something to show for the implementation in a user interface, and `websiteUrl` is the URL of the implementation's website.

**Decision 2: share icons, but keep the website link at one level.** `Tool`, `Resource` and `Prompt` each receive `icons?: Icon[]`, the same type used above. None of the three receives `websiteUrl`, which belongs to `Implementation` only.

**Decision 3: allow more than one icon size.** Client interfaces have different needs, so the design supports multiple sizes such as `48x48` and `96x96`, along with `any` for vector formats.

**Decision 4: make both additions optional.** The `?` on `icons` and `websiteUrl` is the basis of backwards compatibility. Existing implementations that never set the fields remain fully compatible, and a client that disregards them continues with its existing behavior.